Fatima administers Claude Desktop on 3P for a publishing house. She wanted Claude to check with editors before using tools on a managed MCP server, so she wrote `"ask-session"` in the server's `toolPolicy`, its per-tool rules. Now editors say the tools can't be used at all, and the app reports a configuration error.

The value is the cause. Claude Desktop on 3P accepts three `toolPolicy` values: `"allow"`, `"ask"`, and `"blocked"`. It reads anything else, including `"ask-session"`, as `"blocked"` for that tool and reports a configuration error. Fatima fixes it by writing `"ask"` in place of `"ask-session"`. In the server's entry, using `"*"` for every tool of the server, the policy becomes:

```json
{
  "toolPolicy": {
    "*": "ask"
  }
}
```

Any other unrecognized value, such as a misspelling of `"allow"`, would block the tool in the same way.